No single switch-over date has to be scheduled when you leave an existing Anthropic organization. A batch job can move this week and a chat backend next month, because the old organization and the new one are independent and can handle requests side by side. Costs follow the same split. Traffic still on the old organization is billed the way it already was, while AWS Marketplace bills the traffic that has moved. This gradual transition ends when all workloads are on the Claude Platform on AWS organization.